**Q: A colleague at my school keeps mentioning "the 4Ds" when we talk about AI. What are they?**

The 4Ds are the four competencies of the 4D Framework, which also goes by the name AI Fluency Framework: Delegation, Description, Discernment and Diligence. Delegation is deciding which work humans do and which work AI does. Description is communicating effectively with AI systems. Discernment is evaluating AI's work critically, and Diligence is taking responsibility for how you use AI.

Claude Academy teaches the framework in its course AI Fluency for K-12 Educators. That course applies each competency to the daily work of pk–12 educators and maps it to tasks teachers already do, from lesson planning to parent communication.